Tool search and input trimming are neighboring levers in Anthropic's cost ordering for the Claude Platform, and neither changes latency. With 500 tool definitions attached, tool search saved 45% in Anthropic's tests, and deferring the toolset of a GitHub MCP server saved 20%. For tools that a task never needs, tool search has no quality cost. Input trimming, the removal of unneeded tokens from what is sent, took a further 21% to 26% off the bill of a small triage agent.